A regional operations manager at a retail chain has set Claude up to handle a task her way, and she wants the entire store operations team to have the same thing. She would rather grant it to the team as one unit.

Her company is on Claude Enterprise, so this became possible on August 13, 2026. On that date Anthropic's Claude changelog announced that Claude Enterprise organizations can share a skill with a whole group. The feature was released in beta.

Two admin steps have to happen before she can use it. An admin must turn on group sharing for skills, using Share with groups in Organization settings > Plugins & skills. An admin must also allow sharing with that particular group, by opening it in Organization settings > Groups and choosing who can share with it. If her organization uses custom roles, her role needs to allow it too.